# Handover memo: the token endpoint client

You're taking over our calls to `https://auth.claude.com/v1/oauth/token`, part of Claude Platform OAuth. It's a Beta Service, so behavior can change. We call it for two grants: `authorization_code` (the code exchange) and `refresh_token`.

**Leave `scope` out of refreshes.** Our connections use `billing:attribution`, which lets us bill a customer's Claude organization. Refreshing such a connection with a `scope` parameter returns `invalid_scope`. You'll see the same error for a scope that our app isn't allowed, or if `billing:attribution` gets removed from the app. In that removal case, attempting an exchange burns the authorization code.

**Don't assume that `invalid_grant` means an old code.** Expired and reused codes do trigger it. So does an approver who has since signed out, and so does a customer who repeats an approval with unchanged scopes while their connection holds a refresh token. A `redirect_uri` or `code_verifier` that disagrees with the code triggers it as well and spends the code, so resending corrected values won't help.

**Check the Console for `invalid_client`.** Either our client ID is unknown or the client assertion (the JWT signed by our identity provider) failed a claims check. The app's **Client authentication history** in the Claude Console names the failing check for this endpoint and for the pushed authorization request endpoint. Revocation calls never appear there; for those, compare the assertion with the required claims yourself.

**Keep our own retry loop.** When a non-refresh response has no string `error`, we retry `429` and `5xx` with backoff and wait at least as long as any `retry-after` header says. `501` is excluded and never retried. The HTTP library's automatic retries might not run for these responses. Other statuses mean that our request is faulty. Refreshes follow their own failure procedure.